Anything that requests a password can be imitated, so a login prompt offered by an AI agent becomes something attackers may copy. In the other direction, a password withheld from the model is harder for a concealed instruction to pull out. Anthropic names both effects when describing how phishing changes once an agent logs in for a person, and both apply to the sign-in form in Claude Duet, which is designed to keep passwords away from the model.